**Causes of `429 Too Many Requests` for plugin calls**

`429 Too Many Requests` has three causes in the Plugins API for Claude Enterprise organizations:

1. The request exceeds a rate limit.
2. The service briefly has no capacity for another upload, served-version change, or marketplace validation.
3. An upload comes from an organization that has exceeded its content-scan rate.

The remedy is the same for each. Read the `retry-after` header, wait that many seconds, and retry.